A Go developer at a newsroom software vendor has started hand-writing key decoding, then wonders whether an existing library could read the key string directly.

The string is `verifier_key`, returned by the `/keys` endpoint of the Access Transparency transparency log (beta, Claude Platform Compliance API) in the form `<origin>+<key_hash>+<base64 key>`. Decoding its base64 part yields a type identifier and then the DER-encoded public key. For `ecdsa_p256_sha256`, the identifier is the single byte `0x02`. For `ml_dsa_65`, it is the byte `0xff` followed by the text `axt.anthropic.com/ml-dsa-65`.

The ECDSA string needs no custom decoding. Any tooling for tlog-tiles, the C2SP specification the log follows, accepts it if that tooling supports ECDSA note keys. The Go `github.com/transparency-dev/formats` module is one example. Code that handles ML-DSA-65 keys must account for the longer identifier before reading the DER bytes.